After Claude Tag creates a named set of access for a Slack channel, an administrator who calls List Bundles won't find it in the results. Fetching further pages doesn't help, because the omission comes from the kind of Bundle and applies on every page. The missing item is one of the Bundles that Claude Tag manages, which an audit through the Claude Tag API can't see. That API is in beta and serves Claude Enterprise organizations only.